`JsonSerializer.Deserialize<JsonElement>(textBlock.Text)` parses the result of a structured outputs request made with a raw JSON schema in the Claude C# SDK. Structured outputs make Claude's response follow the schema, and the JSON arrives as text. Before parsing, the code unwraps each item of `response.Content` through its `Value`, filters with `OfType<TextBlock>()` and keeps the first match. Here `response` is the value awaited from `client.Messages.Create(...)`.

```csharp
if (response.Content.Select(block => block.Value).OfType<TextBlock>().FirstOrDefault() is { } textBlock)
{
    var contact = JsonSerializer.Deserialize<JsonElement>(textBlock.Text);
    Console.WriteLine(contact);
}
```